Firmware builds for an e-bike maker are handled by an agent that follows a skill, a written procedure for flashing and testing motor controllers. Whenever a new board revision arrives, the procedure goes stale, and an engineer patches it by hand after the agent stumbles.

With Claude Fable 5, the agent can take on that upkeep. The model does a good job of updating skills as it works, drawing on what it learns from the current task. The engineer gives it a way to edit the skill and adds an instruction like this:

```text
If this task shows that the flashing skill is outdated or incomplete, update the skill before you finish.
```

A human review of the inherited text is still worthwhile, because skills written for prior models are often too prescriptive for Claude Fable 5 and can degrade output quality.